An approval status can vanish from a Claude API response because of what the request carried. A platform retrieving a user profile to see whether Anthropic approved an end customer (one of the platform's customers) for zero data retention (ZDR) should look at the betas it sends. If a beta's name starts with `user-profiles-`, it shouldn't be sent on this request. Not all such betas drop the status, but some do, and the rule covers the whole prefix.